**Q: I'm planning some weekend hikes and would rather not jump between apps. Can I look for trails from inside Claude?**

Yes. The Claude marketplace lists an AllTrails plugin under the tagline "Find your next hike." AllTrails is an outdoor exploration platform with trail information, and the listing invites users to "find your next outdoor adventure with AllTrails, directly in Claude." The point of that phrase is that trail discovery takes place in Claude itself. The listing page has an "Add to Claude" link for the plugin, which opens in a new tab. For a weekend plan, the AllTrails plugin includes tools such as `find_trails_near_location` and `get_trail_details`.